Amazon Bedrock offers async tools, which let an application report a slow Messages API tool call as running and deliver its result later, on ten models. Those are Claude Fable 5.1, Claude Mythos 5.1, Claude Fable 5, Claude Mythos 5, Claude Opus 5.5, Claude Opus 5, Claude Opus 4.8, Claude Sonnet 5.5, Claude Sonnet 5, and Claude Haiku 5.5. Absent from the list are Claude Fable 5.2, Claude Mythos 5.2, Claude Opus 5.6, and Claude Sonnet 5.6. Amazon Bedrock (bedrock-runtime) is a separate entry with different models.